**Staying ready through a Cloud SQL failover**

On Google Cloud, the example deployment of Claude apps gateway keeps its store in Cloud SQL for PostgreSQL. If you want the gateway's readiness probe to go on succeeding while that database fails over, uncomment the grace setting that the example `gateway.yaml` carries as a comment with the value `300`:

```yaml
store:
  postgres_url: ${GATEWAY_POSTGRES_URL}
  readiness_grace_seconds: 300
```

The field's full name is `store.readiness_grace_seconds`.